**A paused job that expired anyway**

An aquarium's education team interrupted a bulk rewrite of its exhibit labels on Monday, meaning to resume after new species arrived. By Wednesday the job had ended, and the developer went looking for a setting to extend it.

The rewrite was a dynamic workflow run in Claude Managed Agents (beta), a run the agent starts for work with many pieces. A run's lifetime is 24 hours by default, and a pause might not stop that time from passing. A run that outlives its lifetime ends with `result.error.type: "timeout_error"`.

No client setting changes this, because your code can't set the lifetime. The agent can give a run a shorter one. The app should therefore handle `workflow_run.status_ended` arriving during a pause and check it for `timeout_error`. To continue a run that an interrupt paused, send a `user.message` asking the agent to resume while the run is still open.